**Q: Minimum body for creating an Asana task?**

`POST /tasks` in the Asana REST API requires one of `workspace`, `projects` or `parent` inside the body's `data` object, according to the asana-api skill's endpoint reference in anthropics/claude-tag-plugins. Beyond that you can add any of `name`, `notes` or `html_notes`, `assignee`, `due_on` or `due_at`, `start_on`, `followers` and `custom_fields`. This body meets the requirement with `workspace` and adds a name. `WORKSPACE_GID` stands for the workspace's string `gid`, the key that identifies an Asana object:

```json
{"data": {"workspace": "WORKSPACE_GID", "name": "Draft the agenda"}}
```